Microsoft Foundry identifies Claude Opus 4.5 as `claude-opus-4-5`, and Claude Platform on AWS uses exactly the same ID. The string has no date in it. It is spelled like the model's Claude API alias, whereas the Claude API model ID, `claude-opus-4-5-20251101`, ends in a date. Claude Opus 4.5 is a deprecated model, with retirement on January 22, 2027.